A designer who recently started writing React finds a blank space where her product card should be, and a counter that never changes when clicked. The Debugging Guide (`prompts/DEBUGGING_GUIDE.md`) in the archived `anthropics/riv2025-long-horizon-coding-agent-demo` repository gives its coding agent advice for both kinds of frontend bug.

When a component doesn't render, the guide advises logging its props and its state, which shows what data the component has:

```javascript
console.log('[ComponentName] Rendering with props:', props);
console.log('[ComponentName] Current state:', state);
```

When state doesn't update, the guide lists three checks. Check whether the code creates new objects or mutates existing ones. Verify the dependencies in `useEffect`. Look for missing state setters, the calls that should be updating the state. The blank card calls for the two logs, and the frozen counter calls for the three checks.